**Q: How can I see what my tools returned while looping over the tool runner in the Anthropic TypeScript SDK? I'd like to log the results.**

Call `generateToolResponse()` on the `BetaToolRunner`, the beta helper returned by `anthropic.beta.messages.toolRunner()`. It gets the tool response for the last assistant message, if any tools need to be executed, so check the result before reading it:

```ts
for await (const message of runner) {
  const toolResponse = await runner.generateToolResponse();
  if (toolResponse) {
    console.log('Tool results:', toolResponse.content);
  }
}
```

The full signature is `generateToolResponse(signal?)`. The optional argument is an `AbortSignal` that is passed to the tools' `run` methods. When you leave it out, it defaults to the signal from the request options.